**Q: I was chatting with Claude by voice on my walk home and its replies kept stuttering and dropping out mid-sentence. What's going on?**

Choppy or cut-off audio in Claude voice mode (beta) calls for three checks: connection, other apps, and battery.

Start with your internet connection, because voice mode works best when the connection is stable. Next, close other apps that might be using significant system resources on your device. Finally, make sure you have enough battery. Voice processing draws more power than text does, so a low charge matters more during a spoken conversation than a typed one.